The Availability section of `https://platform.claude.com/docs/en/build-with-claude/compaction-thinking-blocks` names the models and platforms on which thinking in kept turns stays valid after on-demand compaction (beta `compact-2026-09-04`). A model that is not listed for a platform should be treated as lacking this form there, as with Claude Fable 5.2, Claude Mythos 5.2 and Claude Mythos 5.1 on Amazon Bedrock. The Models API field `capabilities.compaction`, read with the beta header, is no substitute, since it reports on-demand compaction itself and not the thinking-preserving form.